**How to roll out a Claude apps gateway to the Claude Code CLI and Claude Desktop**

These steps assume a running Claude apps gateway, the organization-hosted service configured by `gateway.yaml`, with `listen.public_url` set to `https://claude-gateway.internal.example.com`.

1. **Write the client file.** Create `managed-settings.json`. The first two keys below are the login keys, which route every developer's `/login` to the gateway.

   ```json
   {
     "forceLoginMethod": "gateway",
     "forceLoginGatewayUrl": "https://claude-gateway.internal.example.com",
     "parentSettingsBehavior": "merge"
   }
   ```

2. **Keep the third key.** Claude Desktop delivers the egress allowlist to the Claude Code sessions embedded in it, and `"parentSettingsBehavior": "merge"` keeps that delivery working.

3. **Deploy the file to each device.** An MDM platform is the typical channel. This step connects the CLI.

4. **Mirror the keys if you use OS-level policy.** When settings arrive through Group Policy on Windows or a configuration profile on macOS, Claude Code ignores most keys in `managed-settings.json` by default. Copy every key from the file into that policy or profile. Continue to ship the file as well, since Claude Code on Windows can use it when it can't read the registry.

5. **Point Claude Desktop at the gateway.** Claude Desktop has its own managed configuration. Set `bootstrapUrl` there to `<listen.public_url>/user/bootstrap`, which in this deployment is `https://claude-gateway.internal.example.com/user/bootstrap`.

6. **Opt users in on the gateway.** Add a `desktop` key to the gateway policy of the users who should connect with Claude Desktop.